**Q: Can I get the Claude API skill's search to try a model swap and a prompt rewrite in one go? And does it just loop forever?**

The `hillclimb` command, which searches for a better configuration against an evaluation set, proposes one change each round and runs the full set on it. Adoption takes two things: the number has to move, and the mechanism that the search predicted has to show up in the usage data. When Anthropic's first tau2-bench retail search lowered Claude Opus 5's effort to `low`, the status line recorded `mechanism confirmed (output tokens -34% with calls flat)`.

It doesn't loop forever. Three rounds in a row with no gain end the search, and the winner is then re-tested on fresh runs.